A shipping company has a Claude-powered assistant that answers integration questions about its tracking API. The developer had a model draft the scoring criteria for testing it, and one line says good answers must mention a delivery-estimate field in the response. Accurate answers keep failing, because that field doesn't exist.

Those criteria are the eval's rubric, the text a grader uses to score each output. Rubrics are as prone to hallucination as any other generated text. Any criterion that asserts a checkable fact, such as "the API returns field X," should be verified against docs or code before it is baked in.

For the shipping assistant, the developer reads through the rubric, marks each factual claim, and confirms it against the tracking API's reference or its implementation. The line about the invented field gets corrected or removed before grading runs.